It is tempting to run a countdown and guess whether the Claude Messages API still holds a conversation before sending the next turn. Skip the countdown and let the request itself be the test. A `thread_not_found` error on a continue request is the signal to replay, which means resending the full conversation in a create request. Handled this way, message threads (beta) require no timer in the application.